**Q: Local or remote? I can't tell which Compliance API session family holds the output of a Cowork scheduled task that ran in the cloud.**

Remote. The Compliance API divides sessions into local ones, which run on users' machines, and remote ones, which include sessions in Anthropic-managed cloud environments. Cloud runs of Cowork scheduled tasks come back from the remote session list. Each session is one conversation with Claude, and its transcript contains the prompts, responses, tool calls, and tool results.

You need a Claude Enterprise organization and a Compliance Access Key with the `read:compliance_user_data` scope. An Admin API key gets 403 Forbidden.

Deleting the task also removes these sessions. Once a user deletes it, the sessions that its runs started are deleted and cannot be recovered through the Compliance API.